In the ticket-deflector skill's refund-request example, from Anthropic's Small Business plugin, a note is logged on the customer's HubSpot contact after the reply is sent via Gmail. The note opens with "Ticket Deflector" and the date. Using made-up data, the sample reads: "Ticket Deflector — 2026-04-23: Customer reported damaged product. Full refund of USD 64.00 issued via PayPal (PP-3847-XXXX). Reply sent via email."